Dana runs a small bakery and keeps some savings in cryptocurrency on an exchange. She already uses Claude for supplier emails, and she wonders whether it could also see the crypto markets and her own trading account without being able to change anything in it.

The plugin that fits her question is Gemini MCP, listed simply as "Gemini" in the Claude plugin marketplace on claude.com. It brings the Gemini digital-asset exchange directly into Claude. The listing describes it as a secure read-only plugin that connects AI assistants to three things: live crypto markets, prediction markets and the user's trading accounts. Read-only means that the plugin retrieves data for the assistant to read. If Dana's account is on Gemini, she can open the listing at https://claude.com/marketplace/plugins/gemini-mcp and use its "Add to Claude" link, which opens in a new tab.